**Confirmed eligible: is there anything else to accept?**

For internal use of Claude Opus 5.6 with zero data retention, the answer is no, and the same goes for non-promptable offerings. After the Anthropic account team confirms eligibility, these uses call for no further terms with Anthropic, whether the organization falls under the account team case or accesses Claude through a cloud provider. The answer changes for promptable offerings. Unless previously signed terms cover the model, the organization first has to accept the Platform Zero Data Retention terms.